A `ghe_configuration_updated` activity in the Compliance API (`GET /v1/compliance/activities`) describes an admin's update to a GitHub Enterprise (GHE) configuration through five previous/new field pairs:

- `display_name` / `previous_display_name` (strings)
- `github_app_client_id` / `previous_github_app_client_id` (strings)
- `github_app_id` / `previous_github_app_id` (numbers)
- `is_active` / `previous_is_active` (booleans)
- `port` / `previous_port` (numbers)

The unprefixed field holds the new value and the `previous_` field holds the old one. A pair is recorded only when that setting changed.